**Why a registry entry might break or vanish before general availability**

A publisher of a Model Context Protocol (MCP) server may find that registry behavior has changed incompatibly or that stored data has been reset. Both outcomes are possible because the MCP Registry has not yet reached general availability and is still a preview. The place to report an issue is the GitHub tracker of the `modelcontextprotocol/registry` repository: https://github.com/modelcontextprotocol/registry/issues.